**Troubleshooting: the wrong Claude Haiku 4.5 identifier after a move to the Converse API**

*Situation.* An application that called Claude Haiku 4.5 on the Claude API is being ported to Amazon Bedrock's Converse API. Its configuration still names the model `claude-haiku-4-5`, and the team assumes that this string carries over.

*Cause.* The string `claude-haiku-4-5` is the Claude API alias. An alias is a convenience name that resolves to a pinned snapshot, in this case `claude-haiku-4-5-20251001`. Converse belongs to Amazon Bedrock's `bedrock-runtime` endpoint, which also provides the InvokeModel API. Claude Haiku 4.5 is available on that endpoint, but there it goes by a Bedrock-style model ID.

*Fix.* Set the model to `global.anthropic.claude-haiku-4-5-20251001-v1:0` for both Converse and InvokeModel calls. A small Python lookup table keeps the identifiers apart:

```python
HAIKU_4_5_IDS = {
    "claude_api_alias": "claude-haiku-4-5",
    "claude_api_snapshot": "claude-haiku-4-5-20251001",
    "bedrock": "anthropic.claude-haiku-4-5",
    "bedrock_runtime": "global.anthropic.claude-haiku-4-5-20251001-v1:0",
}
```

*Two near misses.* Swapping the alias for the dated snapshot `claude-haiku-4-5-20251001` does not produce the `bedrock-runtime` ID, because that snapshot name is the Claude API ID. Adding a prefix to get `anthropic.claude-haiku-4-5` produces a real Amazon Bedrock ID, but it is the other one. The `bedrock-runtime` ID begins with `global.anthropic.` and ends with `-v1:0`.

*Further reading.* The Model IDs and versioning page of the Claude Platform documentation explains how model IDs, aliases and pinned snapshots work.